Engineers behind a subtitle-editing service want to change how their requests to Claude are sent at the OkHttp level, and they can't find a setting for the change on the client builder.

The first move with the Anthropic Java SDK is to try the available network options, before replacing the default client. If none of them covers the need, the SDK supports a customized `OkHttpClient` in three steps:

1. Swap the `anthropic-java` dependency for `anthropic-java-core`, the artifact that holds the core logic.
2. Copy the `OkHttpClient` class from `anthropic-java-client-okhttp` into the project's own code and customize it there.
3. Construct `AnthropicClientImpl` with the customized client, or `AnthropicClientAsyncImpl` for asynchronous calls.

This works because the implementation classes exposed by `anthropic-java-core` can operate with any HTTP client. The class to copy is the SDK's own `OkHttpClient` from the `anthropic-java-client-okhttp` artifact.